**I assumed our staff would grab the Claude add-in from the public Office add-in store. We're on a Microsoft 365 Government tenant. Won't that work?**

No. Microsoft 365 Government tenants can't use the public add-in store, so that route is closed to your users. With Claude for Government, where Claude for Microsoft 365 is in early access, a Microsoft 365 administrator deploys the add-in. The administrator takes the add-in's manifest, the small XML file that tells Office where to load the add-in from, uploads it in the Microsoft 365 admin center, and assigns it to users. That upload and assignment is what makes Claude available to them in Excel, Word, and PowerPoint.